`client.beta.sessions.threads` is the SDK namespace for managing threads in a Claude Managed Agents (beta) session, where a thread is one agent's context-isolated event stream. `.list` maps to `GET /v1/sessions/{sid}/threads`, `.retrieve` to `GET /v1/sessions/{sid}/threads/{tid}`, and `.archive` to `POST /v1/sessions/{sid}/threads/{tid}/archive`. In Python:

```python
client.beta.sessions.threads.list(session_id)
client.beta.sessions.threads.retrieve(thread_id, session_id=session_id)
client.beta.sessions.threads.archive(thread_id, session_id=session_id)
```

Retrieve and archive take the thread id first and the session id as a keyword argument.